To gather timetables from many ferry operators, a developer hopes Claude can write a sandboxed script that loops over sites and drives the browser from inside the loop.

The browser use toolset on the Messages API doesn't allow that. Calling tools from the code execution sandbox is programmatic tool calling, and neither the browser use nor the computer use toolset supports it. On their entries, `allowed_callers` accepts only `["direct"]`, and listing a code execution caller returns an `invalid_request_error`. Claude calls the member tools directly, and her application runs them.

A toolset entry has three optional fields: `configs` adjusts individual members, `cache_control` sets a prompt-cache breakpoint, and `allowed_callers` restricts who may call. A valid entry looks like this:

```json
{
  "type": "browser_toolset_20260801",
  "configs": { "javascript_exec": { "enabled": true } },
  "cache_control": { "type": "ephemeral" }
}
```